The host `mcp.makebox.ai` is where the Task Manager for GoHighLevel plugin connects. That plugin, offered in the Claude marketplace, lets people plan, create, reschedule and complete their GoHighLevel tasks in a chat. The connection to this host is made by a component that ships with the plugin alongside its skills, a connector named Makebox Ghl.